Every morning, Dmitri's support team asks him for the latest ticket numbers. He wants one page they can open daily that doesn't go stale, and where anyone can tell how fresh the figures are.

Kevin Martin's article "How the Claude Code team uses Artifacts" calls this a living artifact: something Claude makes that provides lasting value, is viewed often, and is frequently maintained or connected to live data. Martin notes that living artifacts need upkeep, and gives this example prompt for requesting one:

```
Make an artifact my team can use daily. Pull live data from [connector], and show when the data was last refreshed.
```

Dmitri replaces `[connector]` with the connector that supplies his team's data. The prompt states daily use, asks for live data in place of a snapshot, and requests a visible last-refresh time. The article also lists a named owner or a routine (a task Claude runs on a schedule) as upkeep.